A developer building a tutoring app on the Claude API shortens long lessons by summarizing the early part and replaying the last few exchanges word for word. On Claude Fable 5.2, the reasoning in those exchanges stops surviving.

The cause is preserved thinking: each `thinking` block's signature records the system prompt, tools and messages that came before it, and the API requires a match when the block is replayed. Swapping early turns for a summary is an edit. This keep-tail shape, like background compaction, has no natural append-only form unless the product can use the `compact-2026-09-04` beta, which provides on-demand compaction. The developer should check which models and platforms offer that beta and measure it as one more scheme. Without it, the work is to measure the cost and explicitly set `prefix_mismatch_behavior` to `"error"` or `"drop_block"`.